# Decision guide: adaptive or manual thinking on Claude 4.x models

The Claude API has two mechanisms for thinking. Adaptive thinking (`thinking: {"type": "adaptive"}`) lets Claude choose when and how much to think. Manual extended thinking (`thinking: {"type": "enabled", "budget_tokens": N}`) is the legacy mechanism, where the request supplies a token budget. All the models below have thinking off by default, so they think only if the request sets `thinking`.

| Model | ID | Supported mechanism |
| --- | --- | --- |
| Claude Opus 4.8 | `claude-opus-4-8` | Adaptive only |
| Claude Opus 4.7 | `claude-opus-4-7` | Adaptive only |
| Claude Opus 4.6 | `claude-opus-4-6` | Adaptive or manual |
| Claude Sonnet 4.6 | `claude-sonnet-4-6` | Adaptive or manual |
| Claude Opus 4.5 | `claude-opus-4-5-20251101` | Manual only |
| Claude Haiku 4.5 | `claude-haiku-4-5-20251001` | Manual only |

Claude Sonnet 4.5 also belongs to the manual-only group, but it is retired everywhere except Amazon Bedrock (`bedrock-runtime`). Claude Opus 4.5 is deprecated on Anthropic-operated platforms.

**If you use Claude Opus 4.7 or Opus 4.8,** choose adaptive. From Claude 4.7 onward, a request with `type: enabled` and a `budget_tokens` value fails with a 400 error.

**If you use Claude Opus 4.6 or Sonnet 4.6,** either mechanism works, and these two are the only models in the table with a choice.

**If you use Claude Haiku 4.5, Opus 4.5, or Sonnet 4.5,** set a manual budget. Treat `budget_tokens` as a target and not as a hard ceiling, and remember that it covers the full thinking, whatever the length of the summary that comes back. Unless you use interleaved thinking, the budget has to be smaller than `max_tokens` so that the response has room.